Testing an onboarding flow, a product manager passes only a new employee's details to the Zoom plugin's `provisionUserWithMeeting` function, with an empty meeting object, and is puzzled by the title and time that appear.

The function fills gaps with its own defaults:

```javascript
topic: meetingInfo.topic || `${user.first_name}'s Meeting`,
type: 2,
startTime: meetingInfo.startTime || new Date(Date.now() + 3600000).toISOString(),
duration: meetingInfo.duration || 60,
timezone: meetingInfo.timezone || 'America/Los_Angeles'
```

A user named John gets a meeting titled "John's Meeting". The start time is one hour (3600000 ms) from the moment the code runs, written as an ISO string. The duration is 60, and the timezone is 'America/Los_Angeles', not the 'UTC' default of the lower-level `createMeetingForUser` helper it calls. Supplying `topic`, `startTime`, `duration` or `timezone` replaces the matching default.